A new hire on an internal tools team is asked to document what can be read about Claude's setup in each Slack channel, and which value wins when several levels configure the same thing.

In the Anthropic Terraform provider, the `anthropic_beta_claude_tag_slack_channels` data source returns `items.settings` for each Claude Tag channel, with six read-only attributes:

- `enabled`, whether Claude is on
- `environment_id`
- `guest_policy`
- `instructions`
- `model`
- `reply_mode`

For four of them, `enabled`, `environment_id`, `guest_policy` and `model`, the nearest settings level that sets the value decides. The remaining two follow other rules. `instructions` joins the text of every level that sets it, broadest first, and `reply_mode` is stored only by a channel. By default `settings` shows what the channel itself stores; setting `include_inherited = true` shows what applies in it.